**Questions asked before moving a Claude Managed Agents workload to a self-hosted environment**

*Which kinds of tools can the agent have, and does hosting matter for them?*
Claude Managed Agents sorts tools into three kinds according to who runs them: prebuilt Claude Agent tools (`agent_toolset_20260401`), MCP tools (`mcp_toolset`) and custom tools, which the developer's own application runs. The environment type, `cloud` or `self_hosted`, changes who runs part of the prebuilt set.

*What is in the prebuilt set?*
Eight tools: `bash`, `read`, `write`, `edit`, `glob`, `grep`, `web_fetch` and `web_search`.

*Who executes `bash` and the file tools today, in our `cloud` environment?*
Anthropic does, on the session's container.

*And after the switch to `self_hosted`?*
Your own worker supplies the file and bash tools and runs them. Plan for that worker as part of the migration.

*Does our worker also have to perform searches and fetch URLs?*
No. `web_search` and `web_fetch` always run on Anthropic's servers, whether the environment is `cloud` or `self_hosted`. They are the exception to the handover described above.

*Can we use only some of the prebuilt tools?*
Yes. The toolset can be enabled all at once, or each tool can be configured individually with `enabled: true` or `enabled: false`. This entry keeps everything except the two web tools:

```json
{
  "type": "agent_toolset_20260401",
  "default_config": { "enabled": true },
  "configs": [
    { "name": "web_fetch", "enabled": false },
    { "name": "web_search", "enabled": false }
  ]
}
```

*Is on or off the only control over the web tools?*
There are domain restrictions too. `allowed_domains` and `blocked_domains` restrict `web_search` and `web_fetch`.